**The `resource_metadata` parameter in MCP 401 responses**

`resource_metadata` is a parameter that an MCP server can place in the `WWW-Authenticate` header of a `401 Unauthorized` response. Under the Model Context Protocol (MCP) specification 2026-07-28, its value is the URL of the server's protected resource metadata, a document that says where the authorization server is. When the parameter is present, the MCP client extracts the URL and sends a GET request to it. The MCP server returns the metadata, which contains the authorization server URL.